**Describing a server and a tool in the Workers MCP example**

A tool in the Cloudflare Workers MCP (Model Context Protocol) example of Anthropic's `build-mcp-server` skill answers through an async handler that returns a `content` array:

```typescript
return { content: [{ type: "text", text: JSON.stringify(results, null, 2) }] };
```

The tool's `description`, its `inputSchema` written with zod, and `annotations` such as `{ readOnlyHint: true }` sit in one config object. Name, config and handler, in that order, go to `registerTool()`. Server-level details are set elsewhere: `{ name: "my-service", version: "0.1.0" }` is the first argument, and an object with an `instructions` string the second, of `new McpServer()`.